**Q: How do I see how much of a Claude Enterprise user's spend was web search rather than tokens? `cost_type` is null in everything I get back.**

A null `cost_type` means the row is the combined total. In the legacy per-user cost report, the field names the cost component, which is `tokens`, `web_search` or `code_execution`. Group by `cost_type` to get one row per component for each user. The endpoint requires a Claude Enterprise plan and an API key with the `read:analytics` scope.

```bash
curl -G https://api.anthropic.com/v1/organizations/analytics/user_cost_report \
    -H 'anthropic-version: 2026-10-21' \
    -H "Authorization: Bearer $ANTHROPIC_API_KEY" \
    -d 'starting_at=2026-09-01T00:00:00Z' \
    -d 'group_by[]=cost_type'
```